**Once Claude is in our Slack group DM, it only sees the messages where someone types @Claude, right?**

No, that belief is mistaken. With Claude Tag in a Slack group DM, Claude reads every top-level message in that group DM, whether or not the message mentions it. It may also reply without being mentioned. An @Claude mention with a request is how you get started, but after Claude is one of the people in the conversation, a reply can arrive even when nobody typed its name. Anthropic stated this behavior on October 2, 2026, in the changelog entry announcing group DM support for Claude Tag, which was then in beta.